**My vault already has a GitHub credential, so I figured that's where the token for a mounted repo lives too in Claude Managed Agents. Is that correct?**

Those are two separate slots. The vault, a store for MCP server credentials, holds the GitHub MCP credential and is attached through `vault_ids`. The mounted repository is a `github_repository` session resource, and it carries its own `authorization_token`. With the Ruby SDK you supply both in one call to the beta method `client.beta.sessions.create`, using an existing agent, environment and vault:

```ruby
session = client.beta.sessions.create(
  agent: agent.id,
  environment_id: environment.id,
  async_tools: {type: "enabled"},
  vault_ids: [vault.id], # GitHub MCP credential
  resources: [
    {
      type: "github_repository",
      url: "https://github.com/org/repo",
      mount_path: "/workspace/repo",
      authorization_token: "ghp_your_github_token" # repository token
    }
  ]
)
```